You already created the class yourself, so the chart should use it and not make another. That is the situation for an operator of self-hosted Claude Managed Agents on Amazon EKS who has applied a Kubernetes RuntimeClass for `runc`, the standard container runtime. Setting `create` to `false` keeps the chart on EKS from generating its own class, and `name` identifies the class to use:

```yaml
runtimeClass:
  name: runc
  create: false
```

Both settings belong in the sandbox values file, `cma-values.yaml`.